A special education teacher has pages of observations about one child and needs to turn them into a full written plan. Typing quickly, he leaves the child's name in his notes and notices only afterward.

MagicSchool's Individual Education Plan (IEP) generator is designed with that slip in mind. MagicSchool is an AI copilot for educators and students that uses Claude, and this tool drafts comprehensive plans based on teacher observations while protecting student privacy. Founder Adeel Khan explains how: "If you accidentally include the student's name, the AI removes it in the background."

Anthropic's case study gives the IEP generator as an example of the priorities of MagicSchool's core audience, which Khan says places enormous value on privacy, safety and responsible AI use. The teacher supplies the observations, and the generator returns a draft plan.